An email approval can support a SOX control test if its approver and date are identifiable, and an observation note can do so if it records date, location and observer. System audit logs qualify when they show who acted and when, and re-performed calculations qualify when the results match. Signed or initialed approval documents and screenshots of system-enforced controls also count. Together these form the list of sufficient evidence in the audit-support skill of the finance plugin in Anthropic's knowledge-work-plugins repository.